**I want to close a bill through the TRES plugin but have no idea exactly when we paid it. Does that block the match?**

It doesn't. When tres-invoice-bill-matching, a skill in the TRES Finance plugin for Claude Code, starts from an invoice or bill and uses its fallback search (always for bills, and for invoices with zero suggestions), Claude is told first to ask for an approximate payment date and to remind you that a tx hash is fastest. If you can't be specific, the default window is `[dateCreated, dateCreated + 60 days]`. It runs forward from the creation date because the skill holds that payments happen on or after the bill or invoice date, usually within days, and not before.